**Troubleshooting: an MCP tool call in Claude Code stops after 60 seconds**

*Symptom.* A tool on a remote MCP (Model Context Protocol) server times out after about a minute, although the default tool timeout is far longer.

*Cause.* Two timers are involved. `MCP_TOOL_TIMEOUT` limits overall tool execution and defaults to 100000000 milliseconds, roughly 28 hours. Separately, every request to an HTTP, SSE, or claude.ai connector server has its own 60-second default limit. Servers on stdio or WebSocket have no per-request timer, so this cause does not apply to them.

*Fix.* Set `MCP_TOOL_TIMEOUT` above 60000, which raises the per-request limit:

```bash
export MCP_TOOL_TIMEOUT="300000"
claude
```

To change only one server, give it a `timeout` field above 60000 in `.mcp.json`. That field overrides the environment variable for that server.

*Changes that do not help.*

- Raising `MCP_TIMEOUT` has no bearing on tool execution. It is the startup timeout for MCP servers, 30000 milliseconds by default.
- A lower tool timeout cuts the overall execution time, while the per-request limit remains 60 seconds.
- Writing seconds instead of milliseconds misfires. An `MCP_TOOL_TIMEOUT` below 1000 is floored to one second, and a per-server `timeout` below 1000 is ignored.

*If the idle timeout aborts the call instead.* `CLAUDE_CODE_MCP_TOOL_IDLE_TIMEOUT` can abort idle tool calls. On Claude Code v2.1.203 or later, a per-server `timeout` of 1000 or more doubles as the minimum idle window for that server's calls, so the idle timeout never ends them sooner than that value.